Devon's operations team keeps the abilities its agent may use in one comma-separated setting, `"pdf, docx,"`, and Python code splits it on commas. Startup now fails, and nobody sees anything wrong with the names.

Splitting that string yields `" docx"` with a leading space and a trailing empty entry. The Claude Agent SDK rejects both in the `skills` list, the `query()` option that names the Agent Skills (`SKILL.md` packages) Claude may invoke. Entries that trigger rejection include:

- an empty name
- a name with parentheses, commas, or control characters
- a name padded with whitespace
- a wildcard form, either a bare `*` or a `:*` suffix

The check runs from Python Agent SDK 0.2.129 and TypeScript Agent SDK 0.3.221 onward. Devon cleans the input first:

```python
raw = "pdf, docx,"
names = [n.strip() for n in raw.split(",") if n.strip()]
options = ClaudeAgentOptions(skills=names)
```